The client-letter skill in the legal-clinic plugin of Anthropic's claude-for-legal repository does not give substantive advice. It offers a test based on what the letter would say. If the content amounts to "here's what I think about your case" or "here's what you should do," the letter is not routine. Such a message belongs to `/status client` or to a conversation with the professor first.